Creating a session is not the same as approving what happens in it. In self-hosted Claude Managed Agents the model chooses each tool call, so a caller named in the call's signed agent identity token has not necessarily agreed to that call. With single sign-on, the token that an MCP server or gateway receives for a tool call can identify the caller that created the session. The claims that do so are `actor_sub` and `actor_iss`.